# Choosing among `modelOverrides`, `modelPicker` and `modelPricing` in Claude Code

Three Claude Code settings keys deal with models at the organization level. All three are unset by default.

**Requests must reach a particular provider resource.** Use `modelOverrides`. It is an object that maps Anthropic model IDs to provider-specific IDs, such as Amazon Bedrock inference profile ARNs. Each entry in the model picker then uses its mapped value when calling the provider API. The key works in any settings file: user (`~/.claude/settings.json`), project (`.claude/settings.json`), local (`.claude/settings.local.json`) or managed, meaning the settings your organization deploys.

**The `/model` menu should show the models your organization runs.** Use `modelPicker`, which requires Claude Code v2.1.242 or later. You write the rows in the order you want, with labels of your choosing, and they appear either after the built-in lineup or in place of it. Claude Code honors the key in managed settings, `--settings` and user settings. It ignores the key in project and local settings, which stops a cloned repository from relabeling the picker. When several of the three accepted sources set it, the highest provides the entire lineup and nothing is merged.

**Dollar figures should match the bill.** Use `modelPricing`, also v2.1.242 or later, when your organization has contracted rates. You enter the rates yourself, since Claude Code reads them from neither the contract nor the Claude Console. The key is managed-only: deploy it through server-managed settings, an MDM policy, a `managed-settings.json` file or a policy helper. User, project and local settings, `--settings`, and the user-writable HKCU registry on Windows are all ignored. With server-managed settings, a session shows list price until its settings fetch confirms the key.

| Key | Changes | Read from |
| :- | :- | :- |
| `modelOverrides` | ID used with the provider | Any file |
| `modelPicker` | Rows in `/model` | Managed, `--settings`, user |
| `modelPricing` | Reported cost | Managed |